**Q: Is there something ready-made I can send students and faculty when we open up Claude for Education, or do I have to write an intro from scratch?**

There is a ready-made resource. Anthropic suggests that Claude for Education administrators share the Claude Help Center article "FAQs on using Claude for Education at your university" to help users get started successfully. It is written for students, faculty, and other users of the account. The address is https://support.claude.com/en/articles/11139144-faqs-on-using-claude-for-education-at-your-university. Sharing it complements the documented support channel for user escalations that Anthropic recommends setting up before going live.